Cached prompt prefixes, created through prompt caching on the Claude API, continue to occupy the context window. The context window is all the text a model can reference while generating a response, the response included. Caching a prefix changes what you pay for its tokens. It does not change whether those tokens count toward the window, so a cached prefix uses the same context space it would use uncached.